**Design notes: cost engineering in EvenUp's pipeline**

Emre Yamangil, Principal Machine Learning Engineer at the personal injury AI startup EvenUp, summed up the company's position on spending: "Cost is something you engineer." He said that getting one case right is easy, and that the hard part is getting the hundred-thousandth case right at a cost a firm can actually afford. Anthropic's EvenUp case study shows three practices.

**Note 1: Read each page at the lowest rung that works.** Case records often run to 1,000 pages or more. AI Drafts, EvenUp's Claude-supported drafting product, starts with real text, moves to standard OCR when it has to, and turns to Claude's vision only for scanned bills and checkbox forms that the first two methods cannot handle.

**Note 2: Pay more where the result justifies it.** Vision is the most expensive rung, and EvenUp accepts the price because a misread number harms the client directly. The demand may ask for too little, or the adjuster may catch the error and the firm loses credibility. A separate feature, which totals what a case is worth on paper, works from records the pipeline has already extracted and validated. For smaller cases, meaning those under 150 pages, a single Opus pass outperformed a longer chain and raised accuracy on past medical expense totals by 14 points. Claude Opus 4.8 is the Opus version the case study names.

**Note 3: Measure every task.** Because EvenUp tracks the cost of each task, a spike traces to its source within a day.